A news-monitoring service has restricted its Claude organization to its own server addresses. The developer now hunts for the address of a nightly cloud agent to add, and assumes the restriction also fences that agent in.

IP allowlisting (beta) covers the requests your organization sends and does not cover the agents themselves. In Claude Managed Agents (beta), where allowlisting works only on the first-party Claude API, a session in a cloud environment has no address to add. That holds even when a scheduled deployment starts the session.

Controlling where the agent can connect remains a separate job: set the environment's `networking.type` to `limited`, with only the hosts the agent needs. The allowlist also should not be trusted to contain an agent that holds a Claude API key or a Claude API access token. Keep both away from the agent, and do not supply them through a vault either.